**Claude is halfway through a response in Claude Code and I just realized it needs another directory. Do I have to wait for the turn to end before `/add-dir` has any effect?**

No. `/add-dir <path>` adds a working directory for file access, and you can run it while Claude is still responding. Once you confirm the add, Claude's next tool call can access that directory.

If you have hooks configured, expect one more thing to happen: Claude Code runs your `DirectoryAdded` hooks after a successful add. The trigger is the add succeeding, so those hooks follow a completed `/add-dir`.